**Q: I was counting on `tasks/cancel` to clean up when the user quits Claude Code. My MCP jobs keep running instead. Am I missing something?**

Claude Code doesn't send `tasks/cancel` on exit, so quitting won't trigger your cleanup. It sends that method, for example, when Claude or the person stops the task while your MCP server is connected.

An exit doesn't mean the task is abandoned: a person can leave while a remote server's task runs, resume the session later, and have Claude Code ask about the same `taskId` on a new connection. Handle `tasks/cancel` for deliberate stops, and don't treat it as a signal that the session ended.